**Which Events notification arrives on `subscriptions/listen`**

A shared stream suits a message with no arguments, cursor or other state tied to an individual subscription. In the Model Context Protocol (MCP) Events extension, push subscriptions do carry such state, so they stay off the shared `subscriptions/listen` stream and use `events/stream`. Exactly one Events notification is free of per-subscription state and travels on `subscriptions/listen`. Under SEP-3415, the proposal dated 2026-10-05, that notification is `notifications/events/list_changed`.